On Microsoft Foundry, changing effort partway through a conversation with Claude Opus 5.6, Claude Fable 5.2 or 5.1, or Claude Mythos 5.2 or 5.1 is listed only for the option hosted on Anthropic. The other hosting option covers this beta feature, per-message effort, for Claude Haiku 5.5, Claude Sonnet 5.5, Claude Sonnet 5.6, Claude Opus 5 and Claude Opus 5.5. That five-model option is Microsoft Foundry (hosted on Azure).